`managed-agents-2026-04-01` is the beta header for Claude Managed Agents. The feature has beta status, and that status is the same on each of the four platforms that offer it: the Claude API, Amazon Bedrock, Claude Platform on AWS, and Claude Models on Google Cloud (Anthropic managed). A developer who meets this string in a request can read it as the marker that the request uses the Managed Agents beta.